An OpenTelemetry destination on Claude Platform, meaning the OTLP endpoint and credentials that the Claude API uses to deliver spans, has size limits on its URL and headers. The endpoint URL can be up to 2,048 characters long. The destination can carry up to 20 request headers. A header name can be up to 128 bytes and a header value up to 4,096 bytes. Added together, all header names and values must come to no more than 16,384 bytes.